While reading request logs, a developer at a real-estate firm notices that one request from her Ruby agent lacks its stop strings and its required output format. It is the request that summarizes the conversation, and she fears the settings are gone for the rest of the run.

The omission is deliberate and temporary. After `#compact_before_next_turn` (with `betas: ["compact-2026-09-04"]`), the Anthropic Ruby SDK's beta tool runner sends a compaction request, whose summary replaces the messages. The API doesn't accept certain params together with `compaction`, so the runner leaves these out of that request:

- `context_management`
- `stop_sequences`
- a `tool_choice` that forces a tool (`any` or `tool`)
- the output format: `output_config[:format]`, also in each entry of `fallbacks`, or the deprecated `output_format`

They are sent again on later requests, so she does not have to remove or restore them herself.